**Which Rust SDK method handles incoming agent webhooks?**

*I've searched the sessions and agents resources of the Claude Rust SDK and found nothing for webhooks. My endpoint already receives Managed Agents deliveries. What do I call on them?*

Webhooks have their own resource under `client.beta()`, since Managed Agents is in beta. The method is `verify`, and it takes two arguments from the delivery: the raw request body and the request headers.

```rust
let event = client.beta().webhooks().verify(&body, &headers)?;
```

You don't need to set a beta header, because the methods under `client.beta()` add theirs automatically. If you use one of the cloud platforms' clients, note that only `platforms::aws` and `platforms::google_cloud` have the Managed Agents methods.